**Q: `getSipDialingWithPasscode` starts with "get", so it's a GET request to Zoom, right? Also, what's under the PAC tag?**

Despite the name, it is a `POST`. The Zoom Meetings API obtains a meeting's SIP URI with passcode through `POST /meetings/{meetingId}/sip_dialing`, and `getSipDialingWithPasscode` is simply that call's operation ID, its name in Zoom's OpenAPI document. It is listed under the Meetings tag.

The PAC tag holds a single operation, and that one is a `GET`: `/users/{userId}/pac` lists a user's PAC accounts under the operation ID `userPACs`.

```
POST /meetings/{meetingId}/sip_dialing   getSipDialingWithPasscode
GET  /users/{userId}/pac                 userPACs
```

Both entries come from the Meetings reference in the Zoom plugin for Claude (anthropics/knowledge-work-plugins), and both paths are relative to the base URL `https://api.zoom.us/v2`.